# Design note: the spiffe-helper sidecar for Claude API access on Kubernetes

**Context.** A pod has an identity from Idira Secure Workload Access (SWA) and calls the Claude API through Workload Identity Federation. The Claude SDK reads the pod's JWT-SVID, a short-lived token carrying its SPIFFE ID, from a file that spiffe-helper writes.

**Configuration.** `helper.conf` names the SWA Agent socket, the output directory and the Anthropic audience:

```text
agent_address = "/tmp/swa-agent/public/api.sock"
cert_dir      = "/run/swa-agent/anthropic"
daemon_mode   = true

jwt_svids = [{
    jwt_audience       = "https://api.anthropic.com"
    jwt_svid_file_name = "token"
}]
```

The file named `token` lands under `cert_dir`. On VMs and bare metal, `agent_address` is `/run/swa-agent/api.sock` instead.

**Container.** A sidecar runs `spiffe-helper -config helper.conf` as the same user as the application. `helper.conf` is mounted in the sidecar's working directory, and a ConfigMap is one way to supply it.

**Token volume.** An `emptyDir` with `medium: Memory` is mounted at `/run/swa-agent/anthropic` in both the sidecar and the application container. Because memory backs it, the token stays off disk.

**Socket volume.** The sidecar reaches the agent through a `hostPath` volume that mounts `/tmp/swa-agent/public` at the identical path. The design mounts the directory and not `api.sock` directly, which lets the mount survive a restart of the SWA Agent.

**Access.** The token file is a credential. Whatever process can read it can call the Claude API as this workload, so read access is limited to the workload. After deployment, confirm that the application can read `token` in `cert_dir`.